**Proxy platforms supported by Tenant Restrictions**

Tenant Restrictions for Claude (Enterprise plans and Console organizations) depend on a proxy that injects an allowlist header. The supported platforms, with the feature used on each, are:

- Cato Networks: Tenant Restriction policy
- Cloudflare Zero Trust / Gateway: HTTP policy that adds custom request headers
- Island: header injection in Island Enterprise Browser, Island Extension and Secure Web Gateway
- Netskope: Header Insertion rules
- Palo Alto Prisma Access: SaaS App Management
- Zscaler ZIA: Cloud App Control policies
- Generic HTTPS proxies with header injection capability